Five characteristics set agentic AI apart from traditional software in ways that matter for security: acting without a human approving each step, accessing tools, making decisions, retaining context from one session to the next, and coordinating with other agents. Each one brings its own concern, ranging from harm at machine speed to attackers pivoting between agents. Anthropic lists these five among the security considerations in its guide "Zero Trust for AI Agents."